**I figured the meeting prep in Claude's Wealthbox plugin just dumps the whole client history into a long report. Is that how it works?**

No. The `prepare-client-meeting` skill in the Wealthbox plugin for Claude creates a briefing that is described as "concise, decision-ready". It does draw on a wide base: the skill synthesizes the complete client relationship across connected systems. The breadth is in the input, while the output is a short briefing meant to support decisions. The skill works for an upcoming meeting with either a client or a prospect. It is one of five skills in the plugin, which provides advisor workflows for Wealthbox CRM.